Two teammates on a beekeeping-log app clone the same repository a month apart and worry about ending up with different releases of the plugin that manages their Claude resources. Their configuration names no version, and their ignore file hides Terraform's lock file.

Both gaps are worth closing, since the Anthropic Terraform provider is in beta and breaking changes are to be expected. The root module's `required_providers` entry names the source and constrains the version:

```hcl
terraform {
  required_providers {
    anthropic = {
      source  = "anthropics/anthropic"
      version = "~> 0.3.0" # replace with the newest minor version on the Registry
    }
  }
}
```

The `0.3.0` is an example, to be replaced with the newest minor version listed on the Terraform Registry. The team also takes `.terraform.lock.hcl` out of the ignore file and commits it.